**Install once, then talk to Claude at the prompt**

Terminal users need two steps to reach Claude Opus 5.6. Step one is the install:

```bash
curl -fsSL https://platform.claude.com/install/ant.sh | sh
```

Step two supplies a model, a token figure and a message:

```bash
ant messages create \
  --model claude-opus-5-6 \
  --max-tokens 1024 \
  --message '{role: user, content: "Hello, Claude"}'
```

Anyone used to writing `max_tokens` in a raw JSON request should note the hyphenated spelling of the flag here. The tool that these steps install and run is `ant`, Anthropic's CLI.